**Q: Suppose someone in a channel talks Claude Tag into deleting an Amplitude user. What technically stops that request?**

On the API key route, the Agent Proxy stops it from authenticating, provided an admin has restricted the Amplitude credential to `GET`. The Agent Proxy is the Claude Tag component that injects the credential at the network boundary, outside the sandbox. With the restriction saved, it attaches the API key and secret key only to `GET` requests under the `/api/` path.

A user-deletion call or a write falls outside that restriction and doesn't match the credential. The proxy never adds the key pair to such a request, so it can't authenticate to Amplitude. Without the `GET` restriction, the saved credential works with every HTTP method.